Lena moved her team's Zoom chat integration from a staging address to a new domain on Monday. Since then, connecting an account fails with a short message:

```
Invalid redirect
```

According to the Team Chat OAuth setup example in the partner-built Zoom plugin (anthropics/knowledge-work-plugins repository), this Zoom OAuth error means a redirect URL mismatch between the code exchange and the Zoom Marketplace configuration. The redirect URL is the app's callback URL, and it appears in two places. One is the app's Marketplace configuration. The other is the `redirect_uri` parameter that the server sends when exchanging the authorization `code`:

```js
// POST https://zoom.us/oauth/token
// grant_type=authorization_code&code=...&redirect_uri=...
```

Lena should compare the `redirect_uri` value in that request with the URL configured in the Marketplace and change whichever one still points to the old address, so that the two match.